**tres-tx-story: fixed node positions**

The tres-tx-story skill, part of the TRES Finance plugin for Claude Code, draws a blockchain transaction as an SVG flow diagram with a viewBox width of 640. It places three nodes at fixed positions and marks them "do not change these": a wallet circle on the left, a contract rectangle in the middle and a wallet circle on the right. The value `node_centre_y` is the vertical centre that all three nodes share.

```
ViewBox width: 640
Left wallet circle:    cx=90,  cy=node_centre_y, r=46
Contract rect:         x=248,  y=node_centre_y-55, width=160, height=110, rx=12
Right wallet circle:   cx=550, cy=node_centre_y, r=46
```